Fundraise Up for Donors is a plugin listed in the Claude marketplace under the tagline "Give to a nonprofit without leaving the conversation". Its purpose is to give an AI assistant access to the nonprofits that are on the Fundraise Up platform. The marketplace listing includes an "Add to Claude" link.